**Q: When memory starts out blank, does Claude just answer first and save notes afterward? I'm curious about the order in the Claude Cookbook memory notebook's first session.**

A: The recorded Session 1 run, on Claude Sonnet 4.6 (`claude-sonnet-4-6`), went the other way: both memory tool operations came before the review. The memory tool gives Claude a file-based store under `/memories`. In turn 1, Claude said it would check its memory first and viewed that directory, which was empty because the notebook had just cleared it. In turn 2, it created a file:

```text
🔧 Memory tool: view /memories
✓ Result: Directory: /memories
(empty)

🔧 Memory tool: create /memories/review.md
✓ Result: File created successfully at /memories/review.md
```

Only in turn 3 did Claude deliver its code review of the multi-threaded web scraper, reporting a race condition in shared state.